**My `main.tf` for the Anthropic provider is written. What commands come next?**

*It declares a variable called `organization_id`, and I don't know where to find that value either.*

Sign in, supply the organization ID, and then run the three Terraform commands. For the Anthropic Terraform provider (beta), the sequence at a terminal is:

```bash
ant auth login
export TF_VAR_organization_id="00000000-0000-0000-0000-000000000000"

terraform init
terraform plan
terraform apply
```

Replace the zeros with your real organization ID. It is shown in two places: on the Organization settings page in the Claude Console, and in the output of `ant auth status`. The `ant auth login` command saves your login in a profile, a named configuration file that the provider uses, and `terraform init` installs the provider from the Terraform Registry.